Claude Code hooks, scripts triggered by events during a session, suit automated checks such as linting and formatting. A hook enforces those rules deterministically. Anthropic's article "How Claude Code works in large codebases," dated May 14, 2026, says this yields more consistent results than writing the rule as an instruction and relying on Claude to remember it.